**If an Owner can switch a feature on in our HIPAA-configured Claude org, I figured it must be safe for PHI. True?**

No. Under the unified HIPAA configuration on Claude Enterprise, some features are available but outside your Business Associate Agreement. Keep protected health information (PHI) out of these even after an Owner turns them on:

- Connectors and MCP servers, including the GitHub integration, and Ask your org
- Plugins, desktop extensions, and Claude in Chrome
- Network access from code execution or cloud sessions, and external websites
- New artifacts, Claude for Microsoft 365, Claude Design, and Claude Science
- Computer access
- Any other beta or research preview feature that isn't marked as covered